Saving a reply for the next turn needs some care once two Claude models have worked on it. The marker that records the handover from the declining model to its replacement stays in the assistant message that goes back to the Messages API. That marker is the `fallback` block, produced by server-side fallback, the beta feature that retries refused requests on another model. Streaming adds an exception: if the first model had already written part of the response, the app omits some of the blocks when it resends the turn.